**My plugin manifest is saved as `draft.json`. How does `claude plugin validate` work out what kind of file it is?**

Claude Code looks at the fields. This applies when the file you pass to `claude plugin validate` isn't named `plugin.json` or `marketplace.json` and isn't in a `.claude-plugin` directory. It validates the file as a marketplace manifest in three cases:

- `plugins` is an array.
- `plugins` and `owner` are both present.
- The file has a field that only `marketplace.json` defines, such as `owner`, and none that only `plugin.json` defines, such as `author`.

When none of those cases applies, Claude Code validates the file as a plugin manifest.

```bash
claude plugin validate ./draft.json
```